The `anthropic-version` header states the API version of a request, with a value such as `2026-10-21`. Every curl call to Anthropic's Admin API, the endpoints under `https://api.anthropic.com/v1/organizations/*` that manage the organization, has to carry it in addition to the credential. Here it accompanies an Admin API key (`sk-ant-admin...`) on a request that lists the organization's members:

```bash
curl https://api.anthropic.com/v1/organizations/users \
  -H "x-api-key: $ANTHROPIC_API_KEY" \
  -H "anthropic-version: 2026-10-21"
```